Where the unique ID of a successful Claude API request can be found depends on the SDK language, and there are three groups. Ruby developers get it through middleware. C#, Go, Java, and PHP developers go through the SDK's raw-response accessor. Python, TypeScript, and Rust place it on the top-level response object, as `request_id()` in Rust and as `_request_id` in the other two. A Python example:

```python
import anthropic

client = anthropic.Anthropic()

reply = client.messages.create(
    model="claude-sonnet-5",
    max_tokens=1024,
    messages=[{"role": "user", "content": "Hello, Claude"}],
)
print(reply._request_id)
```